# Code review: web search schema for an exercise-advice feature

**Submitted change (Python, Claude API):**

```python
web_search_schema = {
    "type": "web_search_20250305",
    "name": "web_search"
}
```

**Comment 1: add `max_uses`.** The schema that enables Claude's built-in web search tool has three required fields: `type`, `name` and `max_uses`. The first two are correct, and the third is missing. `max_uses` limits how many searches Claude can perform. Claude might do follow-up searches based on its initial results, so this cap prevents excessive API calls. It counts searches rather than results, because a single search returns multiple results.

**Comment 2: restrict the domains.** This feature gives exercise advice, so we want authoritative sources. The `allowed_domains` field limits searches to the specific domains in its list.

**Suggested revision:**

```python
web_search_schema = {
    "type": "web_search_20250305",
    "name": "web_search",
    "max_uses": 5,
    "allowed_domains": ["nih.gov"]
}
```

With these values, Claude can run at most five searches, and they are confined to nih.gov.

**Comment 3: check the queries while testing.** When Claude uses web search, the response includes a `ServerToolUseBlock`, which shows the exact query. Reading it tells you what Claude really searched for, such as "best exercises building leg muscle strength scientific research", so you can compare the query with the user's question.

**Before merging:** confirm that our organization has enabled the Web Search tool in the settings console, since the tool cannot be used until it has.